A developer building a .NET travel itinerary app adds a reminder message in the middle of the tool loop. After that change, Claude keeps asking for the same weather lookup, the lookup function never executes, and the conversation stalls.

The cause lies in how the C# SDK's tool runner works. The tool runner is a beta helper that runs the tools Claude calls and manages conversation history, normally appending the assistant message and tool results after each tool-call turn. Calling `SetParams()` or `PushMessages()` inside the loop flags the state as modified. For that turn, the runner skips its auto-append and doesn't run the turn's tool calls.

To fix the stall, the developer runs the tool in their own code and pushes both the assistant message and a tool result with `PushMessages()`, followed by the reminder. Without those two messages, the conversation makes no forward progress.